`eager_input_streaming` should stay off a tool definition when the client points at a custom `base_url`, the address it sends Claude API requests to. The field stops the API from buffering a tool's input, so fragments stream as Claude generates them. A custom address can mean that a proxy or gateway handles the traffic, and any such layer may reject the field. Add `eager_input_streaming: true` only after confirming that the upstream behind that `base_url` is the real API.